**We moved an agent to a self-hosted environment and now our `github_repository` attachment is rejected. Did we break something in the request?**

The rejection is expected. Claude Managed Agents (beta) restricts which resources a session can have when its environment is self-hosted, that is, configured as `{"type": "self_hosted"}`. Such sessions accept only `memory_store` resources. Both `file` and `github_repository` resources are rejected there, so reshaping the request won't help.

Timing matters for the one permitted type as well. A `memory_store` has to be attached when you create the session with `POST /v1/sessions`. It cannot be added afterward through AddResource, `POST /v1/sessions/{session_id}/resources`. Remove the file and repository attachments from any code path that targets your self-hosted environment.